**Creating a workspace before you have its ID on Claude Platform on AWS**

A provisioning job has no ID for a workspace that doesn't exist yet, and on Claude Platform on AWS it doesn't need one. Creating and listing are organization-level operations that work without `anthropic-workspace-id`. The job should call the endpoint of the intended AWS region, because that call fixes the workspace's region. Later get, update, or archive calls put the ID in the URL path and need no header either. All five are Admin API workspace endpoints.